Millions of short app-store reviews pour into an analytics dashboard, and each needs a topic label. The developer has been matching keywords with regular expressions because a model call per review looked unaffordable.

Claude Haiku 5.5 has the lowest listed price in the current lineup, starting from $0.10 per million input tokens and $0.50 per million output tokens. At that starting rate, 100 million input tokens cost $10. The word "from" matters, so a forecast should be checked against Anthropic's full price list.

The low price does not shrink the limits: Claude Haiku 5.5 has a 1M-token context window and 128K maximum output. It supports adaptive thinking, in which the model decides how much to think, steered by the `effort` parameter, whose Claude API default here is `medium`. Its knowledge cutoff is June 2026.